`display` is the setting that asks Claude Opus 5.6 for summaries in the Messages API. Use it if your application shows thinking or the text between tool calls. Ruby spells it `display_`, and C# and Go spell it `Display`. This step applies when migrating from Claude Opus 5, 4.8, 4.7, 4.6, 4.5, 4.1, Claude Sonnet 5.5, or Claude Sonnet 5. From those models, also handle thinking blocks in every response and budget for their tokens.